**From strategic questions to a written strategy: four points in the sequence**

The Parameter Fixation Strategy reference belongs to the scientific-problem-selection skill in Anthropic's bio-research plugin (knowledge-work-plugins repository). It runs in nine phases that help a scientist decide which project parameters stay fixed and which float, or remain open to change. Four points from the later part of the workflow follow in order.

**Phase 5.** The scientist answers four strategic questions to identify the parameter worth fixing: what can be prototyped quickly, what nearby people are unusually good at, what the scientist enjoys so much that it doesn't register as work, and what the scientist's competitive advantage is.

**Phase 6.** A Parameter Flexibility Matrix lists six parameters: system, question, tool, application, timeline and resources. Each gets its current status, the status it should have, and a Yes, No or Maybe on whether it could float if a problem arises. Yes and Maybe answers add up to the flexibility score, and the risk assessment reads: "If <3 can float, you're brittle".

**Phase 9.** The Literature Reality Check turns to PubMed for three searches. One covers successful projects in the area and what they fixed, floated or pivoted from. Another covers failed or stalled projects, often found in discussion sections or preprints, and whether they over-constrained. The last covers method papers and how technology developers chose applications.

**Deliverable.** The result is a 2-page Parameter Strategy Document. Page 1, "Current State and Analysis," begins with a parameter inventory giving status, strategic rationale and flexibility for system, question, tool and application. Timeline and resources, which appear in the Phase 6 matrix, have no rows in this template.